A time marker changes on every request, yet an agent on the Claude API can show one and keep reading its prompt from the cache. The method leaves the system prompt alone, keeps all older markers in the conversation, and adds each new one at the end of the newest `user` message, so the cached prefix continues to match. A lead agent and its helpers share one time source. This is how Anthropic's elapsed-time clock, formatted like `[elapsed 252s]` and tested on Claude Opus 5.5, is applied.